**Custom model ids for an `assume_role` upstream**

A custom `id` in the Claude apps gateway's `models` block keeps a model served through an `assume_role` Amazon Bedrock upstream (Claude Code v2.1.281 or later) from also being served from another AWS account. Its `upstream_model` map must contain only that upstream's name. For such an id the gateway skips every other upstream, so neither the request nor the token count for an aborted request can fail over to another account.

```yaml
models:
  - id: restricted-claude-opus-4-8      # a custom id, not a built-in model name
    upstream_model:
      bedrock-isolated: us.anthropic.claude-opus-4-8
```